**We need Claude Opus 4.6 to produce one very long document, maybe 200K tokens. I was told the model tops out at 128K, period.**

The 128K ceiling is the limit of the synchronous Messages API, not a cap for every way of calling the model. Submit the request through the Message Batches API instead and include this beta header value:

```
output-300k-2026-03-24
```

With that header, Claude Opus 4.6 supports up to 300K output tokens on the Message Batches API, which leaves room for a 200K-token document. Both conditions matter: the request goes through batches, and it carries the header. The 300K limit is a beta capability, and synchronous Messages API calls to Claude Opus 4.6 stay at 128K output tokens.